`allowManagedModsOnly` fails closed in Claude Code's `sec-default` plugin. If the read of managed settings is refused, or the plugin's hook fails, its `.catch` keeps the person's hooks module out and names the failure in the debug log, so a policy that cannot be read blocks every person's mod at load. A plugin that uses nothing still passes unless it sits in a dev-mods folder. The rule exists only where `sec-default` is seated, and where managed settings define `prependPlugins`, that list must name the plugin for the option to apply.